**Briefing: Hebbia and Claude**

**The company.** Hebbia is an AI platform for knowledge work. Its Claude customer case study files it as a small financial services company in North America that uses the Claude Platform. The case study states that Hebbia serves over one-third of the top 50 asset managers, along with Tier 1 investment banks and law firms.

**The work.** Claude powers Hebbia's platform, which analyzes vast amounts of complex documents and generates actionable insights from them. The case study describes the need as most acute in finance and law, where workers have to get through thousands of dense documents to reach critical decisions that take multiple steps of reasoning.

**Where Claude fits.** The relationship has two parts. Hebbia's customers can select Claude as the model for their own analysis, and Hebbia itself relies on Claude internally to run core features of the platform.

**Stated direction.** Hebbia described its goal as a fully autonomous AI knowledge worker. Divya Mehta, a Product Manager at Hebbia, gave a near-term forecast at the time of the case study: "In three months, users will simply drop a folder into Hebbia, and it will orchestrate the analysis, split the document by categories, run all the matrices, and create the final report." The matrices she mentioned relate to Matrix, Hebbia's tool for analyzing many documents at once. On a five-year horizon, the company expected AI to reach true autonomy and to work alongside humans as a partner in knowledge work. Both statements were Hebbia's predictions rather than reports of features already delivered.